**How to Prepare for the Commercial-Legal Interview Without a Written Playbook**

Teams with no written playbook (a record of standard contract positions and fallbacks) answer a fixed set of questions in the cold-start-interview skill of the commercial-legal plugin, part of Anthropic's claude-for-legal repository. These steps get the answers ready.

1. **Name your pain point.** Part 1 ends by asking what makes you groan when it reaches your desk and where the bottleneck lives: review time, negotiation cycles or chasing approvals.
2. **Settle limitation of liability.** Know your standard cap, whether 12 months of fees or a fixed dollar amount. List the carveouts you accept; the skill names confidentiality, IP indemnity and gross negligence as typical ones to confirm. Recall what you have walked away from.
3. **Decide on indemnification.** Expect questions on mutual versus one-way terms, whether IP infringement indemnity is a must-have, and any indemnity you categorically refuse.
4. **Cover data protection.** The skill asks whose data processing agreement (DPA) you use, which vendors need SOC 2, and whether subprocessor approval rights are blocking or notification only.
5. **Review term and termination.** Be ready to state the notice you need for termination for convenience, the longest auto-renewal notice-to-cancel you accept, and whether termination fees are ever acceptable.
6. **Sort governing law** into preferred, acceptable and never.
7. **Pick "the one thing."** This is the single problem that would stop you from signing a contract.

Because you uploaded no playbook, the skill finishes Part 2 by offering to write the captured answers up as a standalone document for the team. It holds the same content as your practice profile, formatted so it can be shared, kept current or given to a new hire.